**Where's the report button for a widget?**

*A widget that Claude built for my iPhone is showing something I want to flag. I can't find anything for that on the Home Screen.*

The option is in the widget's menu once you've opened the widget. There are two ways to open a custom Claude for iOS widget: find it in Artifacts, or tap it on the Home Screen somewhere outside its buttons. From there, tap "···" and then tap "Report content."

These steps are for the custom widgets that Claude makes when you ask for one in a chat, a beta feature on the Pro, Max, and Ultra plans.